**Previewing a Next.js app started with `yarn dev`**

A Next.js project that starts with `yarn dev` and listens on port 3000 needs one preview configuration in Claude Desktop's Code tab. That configuration holds an identifier for the server, the command `yarn`, the argument `dev`, and the port number. It goes in the file `.claude/launch.json`, located at the root of the folder selected when the session started:

```json
{ "version": "0.0.1", "configurations": [{ "name": "web", "runtimeExecutable": "yarn", "runtimeArgs": ["dev"], "port": 3000 }] }
```